**Do Managed Agents and the Messages API both work with a tunneled server?**

Yes. A team that runs its own MCP server might want a Managed Agent to use it this month and Messages API requests to use it later. Either one can do so once the server is attached. The Claude Platform feature that carries the connection is MCP tunnels, and the team's server is called the upstream MCP server. One condition comes first: because MCP tunnels on Claude Platform are a research preview, the team has to request access at https://claude.com/form/mcp-tunnels.